An effect size measured in a small Phase 1 cohort may overstate the real effect. A team whose clinical trial protocol rests on such an estimate can ask Claude, after the draft is done, how statistical power shifts when the effect is smaller than assumed. In one example, given for illustration only, Claude showed power of 90%, 77% and 58% for effects of 3.0, 2.5 and 2.0 points. Claude's answer does not replace a biostatistician's confirmation of the sample size.